Half of the weekly usage limits, listed as "50% of weekly limits", is the share that subscribers to Claude's Max and Ultra plans can spend on the Fable model. Team has the same 50% share, but it applies to premium seats. Other plans handle Fable differently: Pro access comes by way of usage credits, self-serve and sales-assisted Enterprise both list it as included, and Free users cannot use Fable at all.